Luca's parser for a live agent feed assumes that everything it receives is a chat message, and it crashes as soon as something else comes through, such as a user's interrupt.

The feed is Stream Session Thread Events (`GET /v1/sessions/{session_id}/threads/{thread_id}/stream`), a beta Managed Agents endpoint of the Claude API. What it returns is `BetaManagedAgentsStreamSessionThreadEvents`, a server-sent event in a single thread's stream. This is a union of 44 event types. Three of them are `BetaManagedAgentsUserMessageEvent`, `BetaManagedAgentsUserInterruptEvent` and `BetaManagedAgentsUserToolConfirmationEvent`, and there are 41 more.

Luca rewrites the parser to check which kind of event it holds before reading any content. A user message, for example, arrives with `"type": "user.message"`. He handles the kinds his app displays and adds a default branch that skips the others, so that an unhandled type no longer stops the program.